The Feature Development Plugin (feature-dev), found at `plugins/feature-dev` in the anthropics/claude-plugins-official GitHub repository, was written by Sid Bidasaria. Its README gives the version as 1.0.1. The plugin provides the `/feature-dev` command for Claude Code, a 7-phase workflow with specialized agents for codebase exploration, architecture design and quality review.